The Breezing connector for Claude cannot move funds. Breezing, a crypto accounting product, gets its blockchain and exchange data through public addresses and read-only exchange keys. It has no ability to sign transactions, and it has no ability to transfer assets. Its Claude marketplace listing states this limit under the words "What it never does".